**`Invalid request header from the environment · Fix the environment variable`**

This Claude Code message covers values that Claude Code copies into a request header from environment variables other than the auth token and custom header variables. One example is `CLAUDE_AGENT_SDK_CLIENT_APP`. The message means the copied value includes a character that an HTTP header can't carry, such as a line break or a curly quote. The description at the end names the variable you need to fix.